Questions about what ChatGPT, Perplexity, Google AI Mode or Claude answer, about how a site is found on Google, or about the site's own revenue, conversions, paid ads performance, setup and what its visitors did all fall to one part of a Claude marketplace plugin. Flowganise Pty Ltd makes that plugin, Anry, and the component its listing says to use for these questions is `anry-bootstrap`.